**Legal Brain Agent: what it is and what it searches**

Legal Brain Agent, written 「LegalBrain エージェント」 in Japanese, is a plugin on the Claude marketplace, found at claude.com/marketplace/plugins/legal-brain-agent. The headline of its listing reads 「日本最大級の法律データベースを基盤にした、法務特化AIエージェント」, which presents it as an AI agent specialized in legal work and built on one of the largest legal databases in Japan.

The plugin is offered as an MCP server, the component through which Claude reaches the legal database directly. Its developer is Bengo4.com, which the listing calls "Japan's leading legal platform." That description, like the one about the size of the database, is the listing's own.

Research with the agent rests on cross-searching, which means searching across several kinds of material. Four kinds are named among its information sources:

- statutes (法令)
- case law (判例)
- books (書籍)
- guidelines (ガイドライン)

These four are introduced with the word "including," so they are examples from a body of information that the listing describes as vast. Beyond searching, the agent is said to work autonomously, carrying complex research and tasks forward on its own.

Under the heading "Tools," the marketplace page for the Legal Brain Agent MCP server has a single entry:

```
ask_legalbrain
```

The four kinds of material therefore do not appear as four separate tools; `ask_legalbrain` is the only tool name shown.